Pacing, filler words and conversational structure are among the signals tracked while a sales rep talks with an AI character. The rep's speech is turned into text, and the character's next reply is generated in real time. That character could be a frustrated customer, a skeptical buyer or a direct report facing a difficult performance conversation. It is loaded at the start, together with the scenario and evaluation framework, all as the organization defined them. This is how a practice session works in Yoodli, the roleplay platform built on Claude.